The close-management skill in Anthropic's finance plugin counts management review changes and missing supporting documents among common month-end close bottlenecks. Management review changes stem from large adjustments found during review, and the skill addresses them by improving the preliminary review process and empowering the team to catch issues earlier. Missing supporting documents stem from scrambling for documentation at close, and the skill's solution is to maintain documentation throughout the month.